**Decision Guide: Deliver or Go Back?**

The initiating-coverage skill in Anthropic's anthropics/financial-services repository (equity-research plugin) has a quality checklist for a DOCX initiation report and its XLS financial model. The questions below draw on three of its parts.

**Is the valuation work in the model complete?** Add whatever is missing from this list:
- a complete discounted cash flow (DCF) model showing all calculations
- a weighted average cost of capital (WACC) calculation with all components
- a terminal value calculation
- comparable companies analysis covering 5-10 companies
- precedent transactions analysis covering 5-10 deals
- Bull/Base/Bear scenario analysis
- two sensitivity tables

**Does the prose follow the style rules?** Revise sentences that fail to lead with numbers; the checklist prefers "Revenue grew 15% to $1.2B" to "Strong revenue". Write "vs." in place of "versus". Keep the text direct and concise, hold a professional institutional tone throughout, and remove informal language.

**Does the package pass all eight items of the pre-delivery final check?** Both files must exist, and page 1 must show the "INITIATING COVERAGE" header. The report must be 30-50 pages and 10,000-15,000 words, with 12-20 comprehensive tables and 25-35 embedded charts that are actual PNG/JPG files. A test of 3-5 hyperlinks must show that all of them work, and a spot check of 10 numbers must match between the DOCX and the XLS.

One failed item among those eight settles the decision. The checklist's instruction reads: "If ANY item fails, DO NOT DELIVER. Go back and fix."